Halfway through the semester, a 3L named Mei gets another old Corporations final from a friend. She made a study plan from three earlier exams weeks ago, can't remember where it was saved, and wonders whether the new exam means starting over.

The exam-forecast skill of the law-student plugin, in Anthropic's claude-for-legal repository, tells Claude to write each forecast to this location:

```
~/.claude/plugins/config/claude-for-legal/law-student/exam-forecasts/[class]/forecast-[YYYY-MM-DD].md
```

The `[class]` folder separates her courses, and the file name carries the date in year-month-day form. The forecast is versioned. When a student gets another past exam mid-semester, the skill's instruction is to re-run and append. Mei can invoke `/law-student:exam-forecast` again and share the new exam, and the result is appended rather than replacing her earlier work.